A university lab has six students who all log in to one Linux server with the same account, because that was quicker to set up. One student notices unfamiliar turns at the end of a Claude Code conversation that she ran last week.

The shared login explains it. Claude Desktop on Amazon Bedrock offers `/resume`, which lists Claude Code sessions saved on a Linux or macOS SSH host and continues the selected one. People who share an SSH user see each other's sessions in that list. When a labmate selected her session, Claude Desktop copied it to the labmate's device and then wrote the new turns in her file on the server.

The lab's administrator should give each person their own SSH user on the host and have each student connect from Claude Desktop as that user.